All afternoon, a translation service calls the Claude API every 3 minutes with the same glossary at the front of its prompt, and the glossary is written to the cache only once. Each call starts inside the 5-minute window left by the one before it, reads the entry, and resets the clock. This is refresh-on-read in Claude prompt caching. It carries no additional charge and works on both TTL (time-to-live) options, 5-minute and 1-hour, so closely spaced traffic never lets a default entry lapse.